**Q: Did Slack start pushing public channels only once AI agents showed up?**

No. Slack has recommended public-by-default channels since its earliest days. Jaime DeLanghe, its Chief Product Officer, suggests keeping channels public unless there is a specific reason to gate context and knowledge. Agents add a further reason for the practice. Anthropic's article on Slack's human-agent teams notes that a private channel is a blind spot for every agent that reports on it, and it advises making non-sensitive projects, announcements and Q&A channels public so that agents can gain the knowledge they need. People benefit as well, because open context lets new people onboard into history instead of an empty inbox.